An engineering manager learns that part of her team's automated checks had quietly stopped running days earlier, and nobody's phone went off. She asks why the monitoring stayed silent and what should be watched instead.

The On-Call Kit, published at anthropics/oncall-kit on GitHub, contains a made-up test-fixture incident, INC-2005, in which the same question comes up. After the number of executed tests drops with no alert, the character Dan Kovac asks, "how did we not page on this?" Priya Shah answers that nothing failed: "we alert on failures, not on absence." Tests that never ran produced no failures, so the failure-based alerts had nothing to report.

The remedy proposed in the fictional thread is to track the executed-test count, the number of tests actually run. Priya adds the idea to the team's wishlist; the thread does not show it being built.